**Can I put quotation marks around the sentences in Claude's answer that carry citations? I take it they're verbatim.**

Don't assume that. In a Claude API response with citations enabled, from `claude-opus-5-6` or another active model, the `text` of a cited block is the claim in Claude's wording, which can differ from your document. The passage from the document is in the citation's `cited_text` field:

```json
{
  "type": "text",
  "text": "important findings",
  "citations": [{
    "type": "content_block_location",
    "cited_text": "These are important findings.",
    "document_index": 2,
    "document_title": "Custom Content Document",
    "start_block_index": 0,
    "end_block_index": 1
  }]
}
```

Here the answer says "important findings" while the document says "These are important findings." Reserve the quotation marks for `cited_text`, which the API extracts directly.